Four things stay together for the life of a chat with Claude: an API client, a model name, an optional system prompt and the growing history of turns. Wrapping them in one object makes multi-turn code reusable with the Anthropic Python SDK. The first three arrive as constructor arguments, with the system prompt defaulting to `None`, while the history starts out as an empty `self.messages` list. A class you write this way can be called `ConversationManager`:

```python
import anthropic

class ConversationManager:
    """Manage multi-turn conversations with the Claude API."""

    def __init__(self, client: anthropic.Anthropic, model: str, system: str = None):
        self.client = client
        self.model = model
        self.system = system
        self.messages = []

chat = ConversationManager(client=anthropic.Anthropic(), model="claude-opus-5-6")
```